**What to do when a claude.ai usage limit blocks a Claude Code request**

A request stopped by a claude.ai usage limit leaves you with choices: upgrade the plan, add usage credits, or wait and have Claude Code continue automatically once the limit resets. Claude Code gathers these in the menu shown by `/rate-limit-options`. You need a claude.ai subscription to use it, and the wait-and-continue rows need v2.1.234 or a newer version.